# Adding a second AWS region on Claude Platform on AWS

A team runs Claude Platform on AWS (the Anthropic-operated Claude platform reached through an AWS account) with one workspace, created in `us-west-2`. The team now wants to send requests through another region's endpoint. The existing workspace can't follow, because every workspace is bound to one AWS region and this one is reachable only through the `us-west-2` endpoint. The team needs a new workspace.

**1. Create it through the new region's endpoint.** A new workspace takes the region of the endpoint you call to create it. With the Admin API workspace endpoints, the create call acts on the organization and needs no `anthropic-workspace-id` header. The same holds for list, while get, update, and archive carry the workspace ID in the URL path.

**2. Put the new ID on requests.** Inference and resource calls target a workspace, named in a header. IDs are `wrkspc_` plus an alphanumeric identifier:

```text
anthropic-workspace-id: wrkspc_01AbCdEf23GhIj
```

**3. Update IAM policies.** Access is granted or denied by workspace ARN. Fill in the new region and the same `wrkspc_` ID that the header carries:

```text
arn:aws:aws-external-anthropic:{region}:{account-id}:workspace/{workspace-id}
```

**4. Expect separate figures.** Usage, quotas, cost, files, batches, and Skills roll up by workspace, so the Claude Console now gives the team a breakdown for each region.

One limit applies to this plan. The workspace's region decides which gateway endpoint you call and where IAM, CloudTrail, and billing resources are scoped, but it does not pin where model inference runs. For that, set `inference_geo` on each request (supported on Claude 4.6 and later models) or configure a workspace default.